**In our workshops the co-hosts drop in on whichever breakout room they want. Which part of the Zoom Windows Meeting SDK would let my app do that?**

That is the Assistant role, exposed as the `IBOAssistant` interface. According to the Zoom plugin's breakout rooms example, co-hosts typically get this role. It lets a user join any breakout room with `JoinBO(roomId)` and leave the current room with `LeaveBO()`. Both methods return a bool for success.

```cpp
void JoinAnyRoom(IBOAssistant* assistant, const zchar_t* roomId) {
    if (!assistant) return;

    bool success = assistant->JoinBO(roomId);
    std::cout << "[BO] Join room: " << (success ? "OK" : "FAILED") << std::endl;
}

void LeaveCurrentRoom(IBOAssistant* assistant) {
    if (!assistant) return;

    bool success = assistant->LeaveBO();
    std::cout << "[BO] Leave room: " << (success ? "OK" : "FAILED") << std::endl;
}
```